`external_key_id` is the only path parameter of the Claude API's Get External Key endpoint, `GET /v1/organizations/external_keys/{external_key_id}`. It is a string that carries the ID of the External Key to retrieve, and its maximum length is 2048. Among the headers, the endpoint lists `anthropic-version` as an optional string.